Priya has just taken over as platform administrator at a logistics company that builds on Claude. Her predecessor left no notes, and before the busy season she wants to see what throughput caps apply to the workspace that the dispatch team uses.

The Claude API has an endpoint for this, called List Workspace Rate Limits. It lists the rate limits of one workspace. Priya sends a GET request with the dispatch workspace's identifier in place of `{workspace_id}`:

```
GET /v1/organizations/workspaces/{workspace_id}/rate_limits
```

Because the path names a single workspace, she repeats the call with a different `workspace_id` for each workspace she wants to review. Changing a limit is a separate operation, Set Workspace Rate Limits, which uses POST.